Facebook Posts Skills - Automations.app is a plugin listed in the Claude marketplace. Its listing describes a bundle of 12 Agent Skills for organic Facebook Page posts. Between them, the skills cover editorial briefs, captions, calendars, link previews, accessible visuals, approval packets, post inventory, insights, format reviews, comment drafts, experiments and weekly reports. Two of the named skills are facebook-post-editorial-brief and facebook-post-content-calendar.